While tidying a colleague's pull request, Daniel notices that the login provider's address is passed in a plain dictionary. He is tempted to wrap it in a URL type, which looks cleaner to him.

For a server built on the Model Context Protocol (MCP) Python SDK, that cleanup would change the value. The issuer is the identifier of the authorization server, and it is compared character by character. `AnyHttpUrl(ISSUER)` would add a trailing slash, so `https://auth.example.com` would no longer be the same string. Building the settings with `AuthSettings.model_validate` keeps the issuer as it is:

```python
ISSUER = "https://auth.example.com"

auth = AuthSettings.model_validate(
    {
        "issuer_url": ISSUER,
        "resource_server_url": "http://localhost:3000/mcp",
        "required_scopes": ["mcp:tools"],
        "validate_token_resource": True,
    }
)
```

Daniel should leave the dictionary form in place and confirm that `ISSUER` matches the `issuer` value in the authorization server's metadata exactly.